# Runbook: one AWS identity for Go, Java and `ant` jobs on a build server

This runbook covers a build server whose jobs call Claude Opus 4.6 on Amazon Bedrock's `bedrock-runtime` endpoint. All three tools below can draw on the default AWS credential chain, so no keys appear in code.

**Go job.** The `bedrock` package is imported from `github.com/anthropics/anthropic-sdk-go/bedrock`.

```go
client := anthropic.NewClient(
	bedrock.WithLoadDefaultConfig(context.Background()),
)

message, err := client.Messages.New(context.Background(), anthropic.MessageNewParams{
	Model:     "global.anthropic.claude-opus-4-6-v1",
	MaxTokens: 256,
	Messages: []anthropic.MessageParam{
		anthropic.NewUserMessage(anthropic.NewTextBlock("Hello, world")),
	},
})
```

**Java job.** Import `com.anthropic.bedrock.backends.BedrockBackend` and attach it to the client builder.

```java
AnthropicClient client = AnthropicOkHttpClient.builder()
    .backend(BedrockBackend.fromEnv())
    .build();

Message message = client.messages().create(
    MessageCreateParams.builder()
        .model("global.anthropic.claude-opus-4-6-v1")
        .maxTokens(256)
        .addUserMessage("Hello, world")
        .build()
);
```

**Shell job.** `ant`, Anthropic's CLI, signs Bedrock requests with credentials from the default AWS chain as well, with one exception: it does not do so when `AWS_BEARER_TOKEN_BEDROCK` is set. Leave that variable unset on the server if the shell job should use the chain.

**API version hazard.** On Bedrock, Claude models numbered 4.6 or lower, Claude Opus 4.6 among them, don't support API version `2026-10-21`, and requests that send it can return a 400 error. Each job handles this differently:

- For Go and Java, the latest SDK sends that version by default. Stay on the SDK version in use today and pin it at install time.
- For `ant`, the default is also `2026-10-21`. Feed it a request body on stdin in which `anthropic_version` is `bedrock-2023-05-31`.